# Questions about turning off dynamic workflows for yourself in Claude Code

**What is being turned off?** Dynamic workflows, the scripts Claude writes to orchestrate many subagents in the background.

**Which switches do I have?** Three. You can toggle Dynamic workflows off in `/config`, or add `"disableWorkflows": true` to `~/.claude/settings.json`; both choices persist across sessions. You can also set an environment variable, which Claude Code reads at startup, so it applies wherever you set it:

```bash
CLAUDE_CODE_DISABLE_WORKFLOWS=1 claude
```

**Do the IDE extensions or `claude -p` need different settings?** No. Workflows exist in the CLI, the Desktop app, the IDE extensions, non-interactive mode with `claude -p` and the Agent SDK, and every surface uses the same disable settings.

**What goes away?** You lose the `/workflows` progress view, the workflow commands and the `/workflow-authoring` skill. Typing the `ultracode` keyword no longer starts a run, and `/effort` no longer offers the **Ultracode** toggle.

**Will my current run stop?** It won't. A run already in progress when workflows were disabled continues.

**What happens to ultracode?** Turning workflows off makes it unavailable too. No managed setting excludes ultracode alone, so wherever it is available a user can enable it with `/effort ultracode`. An effort cap lowers the effort level at which a session with ultracode on runs, and ultracode itself stays on.